**Q: I spent a while going over a borrower with Claude in Cowork. When I open Claude for Excel, it remembers all that, right?**

It doesn't. Claude for Excel starts its own conversation and does not inherit your earlier one with Claude. Before you switch, ask Claude for a one-paragraph brief containing the cell references and the policy exceptions. Then open the workbook and paste that brief into the sidebar of the Claude for Excel add-in. A pasted brief might read:

```
FY25 spread done. FCCR at 1.18x fails 1.20x — driver is the equipment lease. Walk me through FCCR!D14, then build me a covenant cushion view at +/- 5% revenue and +/- 100bp on the lease assumption.
```

Here FCCR is fixed charge coverage. The later handoff works differently: a Claude for Excel conversation does carry into Claude for Word.